**What a correct MCP App resource reply contains**

Three fields identify a working UI resource when an MCP server answers `resources/read` for an MCP App, which is interactive UI displayed within a Claude conversation. All three sit in an entry of the result's `contents` array. The `uri` field is the `ui://` address, for example `ui://quickstart/dice`. The `text` field carries the page's HTML, starting with `<!DOCTYPE html>` in the quickstart server's case. The `mimeType` field marks the content as an MCP App, and its value is `text/html;profile=mcp-app`.